`shared.ErrorDetailsUnion` is a response type in the `shared` package of the Anthropic Go SDK. Alongside it, the package defines many specific error-details response types, and each of their names ends in `ErrorDetails`. The nine names below are a sample of that set and not the complete list.

```go
shared.ClaudeCodeVersionTooOldErrorDetails
shared.CMEKKeyDisabledErrorDetails
shared.EnforcedSpendLimitReachedErrorDetails
shared.InferenceGeoRequiredErrorDetails
shared.OrganizationOnHoldErrorDetails
shared.RampLimitExceededErrorDetails
shared.RequestBodyTooLargeAfterDecodingErrorDetails
shared.SandboxEgressRestrictedErrorDetails
shared.SkillNameTakenErrorDetails
```